# Who keeps the verification keys current?

Anthropic can accept a JWT in Workload Identity Federation for the Claude API only if it holds the public key matching the token's signature. Identity providers replace their signing keys over time, so someone must keep Anthropic's view of the JWKS (the issuer's published key set) up to date. The issuer's `jwks.type` decides who.

Under `discovery`, the default, Anthropic does the fetching. It loads `<discovery_base or issuer_url>/.well-known/openid-configuration`, follows the `jwks_uri` found there, and retrieves the keys. The optional `discovery_base` is for cases where the discovery URL differs from `issuer_url`. This requires a standard OIDC discovery document on the public internet, as most managed providers offer, among them GitHub Actions, Entra ID, Cloud Run, GKE and EKS.

Fetched keys are cached, both in `discovery` and in `explicit_url` mode. A token signed with a just-published key might therefore meet a signature error for up to 1 minute. The issuer prevents this by publishing the new key at least 15 minutes before its first signature and retaining the old key until the tokens it signed expire. Managed providers typically follow that practice unprompted. Operators of their own issuer, such as a self-managed Kubernetes cluster, a SPIRE OIDC discovery provider, or an Okta custom authorization server with a configured rotation schedule, should verify that their policy publishes ahead of first use.

Under `inline`, the duty is entirely the registrant's:

```json
{ "type": "inline", "keys": [...] }
```

The `keys` array is copied from the JWKS document without its wrapper object. Anthropic sends no outbound request and uses `issuer_url` solely for the `iss` comparison, which suits air-gapped environments, self-managed Kubernetes clusters with cluster-internal issuer URLs, and explicit control over rotation. No automatic refresh exists, so a rotation breaks signature verification for all exchanges until the issuer configuration receives the new JWKS.